This 400 `invalid_request_error` from the Claude API means that a server tool call was left unresolved:

```text
`web_fetch` tool use with id `srvtoolu_01HxbWnMRmbWyMfUtJKC45rA` was found without a corresponding `web_fetch_tool_result` block
```

It arises when Claude directly called a server tool such as `web_fetch` together with a client tool, and the follow-up user message had another block, such as text, after the `tool_result` blocks. The API reads that trailing block as a signal that the assistant turn is over, while the deferred server call still has no result.